**Q: I'm past Claude Code v2.1.246, which restores plan mode on resume, yet my VS Code conversation came back without it. Which configurations change that?**

Four cases add a condition. In each, Claude Code restores plan mode only if you switched to plan mode in version 2.1.335 or later of the VS Code extension:

- The extension chooses the starting permission mode from `claudeCode.initialPermissionMode`, or from the permission mode you selected in an earlier conversation.
- You configured `claudeCode.claudeProcessWrapper`.
- A deny rule removes the `ExitPlanMode` tool.
- The `permissions.denyInsteadOfPrompting` setting is on.

What counts is the extension version at the time you switched to plan mode. To continue planning now, set the permission mode to **Plan** before your next message.